Two organizations sit under one dental-chain account team. One handles patient workloads and has HIPAA readiness turned on. The other, on Google Cloud, hosts only a supply-ordering agent. The agent's developer wants Anthropic's safeguards and worries that the company's Business Associate Agreement (BAA) disqualifies both organizations.

The agreement and the setting have different effects on Enterprise Frontier Safeguards (EFS, in beta). HIPAA readiness is a hard block: an organization with it turned on can't get EFS, so the patient-workload organization is out. The BAA on its own doesn't keep a company from using EFS on Claude Models on Google Cloud (Anthropic managed), so the supply organization isn't blocked by it. A BAA does rule out EFS on two other platforms, so this answer shouldn't be generalized.

EFS isn't covered under the BAA, and no protected health information may enter an EFS workspace.